**Where a hook lives: three changes in Claude Code 2.1.345**

A hook in Claude Code can be defined in several places: in your settings, in a plugin, in a skill, command or agent, in a project, or on the host of a self-hosted runner. Version 2.1.345 (December 10, 2026) made that location matter in three ways.

*Location decided whether an approval counted.* Auto mode was changed to ignore approvals coming from the hooks of skills, commands and agents. Hooks in your settings and in plugins could still approve. A skill that shipped a hook to approve its own actions therefore lost that effect in auto mode, and a team that wanted the approval had to provide it from a settings hook or a plugin hook.

*Location decided how many times a hook ran.* On a self-hosted runner, background hooks in the host's `settings.json` were changed to run even if a project listed the same hook. A hook named both on the host and in the project could run twice. The fix is to list it in one place only.

*Location could block startup.* A runner can be started with the `--hooks-dir` flag, which names a folder. In a change marked breaking, the runner itself or one of its sessions could fail to start if that folder hung or errored for 60 seconds.

When a hook behaves differently after an update to 2.1.345, find where it is defined, then check whether the symptom is an ignored approval, a double run or a failed start.